The `name` field of an entry in the `claude-plugins-official` marketplace is an immutable slug. After a plugin has been published, its `name` must stay the same, because users have it installed under that slug and a rename breaks their install with a `plugin-not-found` error. An author who wants the plugin to be labeled differently in the UI sets or updates `displayName` instead.